When assembling the headers for a tunnel connector token rotation in the Claude API, begin with `anthropic-beta: mcp-tunnels-2026-06-22`, which cannot be left out. The string headers `anthropic-version` and `anthropic-workspace-id` may be added or omitted. These rules describe the Rotate Tunnel Token endpoint at `POST /v1/tunnels/{tunnel_id}/rotate_token`. It belongs to the Tunnels API, a research preview that can change with no deprecation period.